**We're moving an app from Anthropic-hosted Foundry to Azure-hosted Foundry. It uses adaptive thinking on Claude Opus 5.6 and Claude Sonnet 4.6. Will I lose anything?**

Yes, both of those models drop off the list. Adaptive thinking, in which Claude chooses for each request whether and how much to think, is listed for 17 models on Microsoft Foundry (hosted on Anthropic) but only seven on Microsoft Foundry (hosted on Azure), both through the Messages API.

Ten models appear only on the Anthropic-hosted side: Claude Fable 5.2, 5.1 and 5, Claude Mythos 5.2, 5.1 and 5, Claude Opus 5.6, Claude Opus 4.7, Claude Opus 4.6 and Claude Sonnet 4.6.

To keep adaptive thinking after the move, choose among Claude Opus 5.5, Claude Opus 5, Claude Opus 4.8, Claude Sonnet 5.6, Claude Sonnet 5.5, Claude Sonnet 5 and Claude Haiku 5.5.